Answering product questions posted in a Slack channel, briefing executives on renewals at risk, and planning engineering cycles with Command by Asana are three jobs that Asana has handed to AI agents. They come from different teams, and Anthropic chose them as examples in its September 29, 2026 article on Asana's human-agent teams. That article states that whenever agentic work at Asana involves generating documents or running complex tasks, it is powered by Claude.